# Weighted Totals and Why They Are Not Enough

A trade study is the formal method an engineering team uses to choose among design options. The team picks criteria, assigns each a weight, scores every option against every criterion, and ranks the results. The `trade-study-report` skill in the Claude for Manufacturing plugin builds that ranking in Step 3 of its workflow: for each option it multiplies score by weight, sums the products into a weighted total, and ranks the options.

The arithmetic is simple, but it rests on a check that must come first. Every criterion has a direction. Mass and cost are lower-is-better, while other criteria are higher-is-better. The skill requires each direction to be explicit and verified before any total is computed, because reversing one inverts the result silently. The multiplication and addition still look correct, so nothing in the numbers reveals the mistake.

A ranked list also depends on the weights, and weights are subjective. As the skill puts it, "somebody decided cost was 30% and weight was 25%." For that reason Step 4, the sensitivity analysis, is marked "Always. Never optional." Claude is told to vary the weights across a plausible range and report three things: where the winner flips, which criterion the decision actually rests on, and which options win under which weighting regimes.

The skill describes this analysis as its most valuable part and also the part most often skipped. Its argument is that a recommendation offered without a sensitivity check conceals how much the choice of weights determined the outcome.